**Handlers first, connection last: starting an MCP App without React**

To receive tool results in plain JavaScript, an MCP App (an app that Claude Desktop renders for a Model Context Protocol tool call) follows a fixed order. It creates an app instance, attaches its handlers, and only then connects, since handlers aren't invoked before the connection exists. Leaving out the final line is a usual cause of an invisible app. The class that supports this sequence is `App` from the `@modelcontextprotocol/ext-apps` package.

```javascript
import { App } from "@modelcontextprotocol/ext-apps";

const app = new App({ name: "My App", version: "1.0.0" });
app.ontoolresult = (result) => { /* handle tool results */ };
await app.connect();
```